Claude for Google Workspace, in public beta as of October 6, 2026, can use a signed-in user's connectors and skills. Anthropic illustrates this with a quarterly business review (QBR) deck for a customer. Claude can pull the account history from Salesforce and recent call notes through the Google Drive connector. If the QBR format is saved as a skill, the team can build the next deck following the same format and steps.